**`authorization_token` does not cover the GitHub MCP server**

`authorization_token` is the credential attached to each `github_repository` mount in Claude Managed Agents, and it serves that mount. A job that also opens pull requests relies on the GitHub MCP server, which is authenticated separately: it needs a credential stored in a vault, the platform's credential store, through `vaults.credentials.create()`. A session that mounts a repo and opens PRs therefore has two credentials to supply at setup, even though both relate to GitHub.